**Verify role failure without fixed role names**

The verify role failure in **Test setup** for Enterprise Frontier Safeguards (EFS, in beta) customer-owned storage can occur when roles lack fixed names such as `anthropic-efs-ingest`, or when the bucket passed before. Check that the AWS setup completed with the **Connect storage** dialog's file or values, and that the AWS account ID and region you entered match the deployment. Changing either means deleting the storage destination and connecting a new one. A setup file copied from elsewhere can create role names that the test can't find. If you used one, delete the destination and connect another with a new bucket name and the dialog's file.